**Would `max_content_tokens: 0` on a Managed Agents `web_fetch` entry be accepted? And what does that number control?**

Zero isn't valid, because `max_content_tokens` must be a positive integer. In Claude Managed Agents (beta header `managed-agents-2026-04-01`), the setting caps how much of a fetched page's content is included in the context. It belongs on the `web_fetch` entry of the agent toolset's `configs` and does not apply to `web_search`.

With the Python SDK:

```python
client = Anthropic()

agent = client.beta.agents.create(
    name="Paper Reader",
    model="claude-opus-5-6",
    tools=[
        {
            "type": "agent_toolset_20260401",
            "configs": [{"name": "web_fetch", "max_content_tokens": 20_000}],
        }
    ],
)
```

Java and PHP spell the field `maxContentTokens`, while C# and Go use `MaxContentTokens`. In the Claude Console, you set it in the **Raw** view of the agent's configuration.